`client.messages.create` in the Anthropic Python SDK takes both web tools through its `tools` argument. The search entry has type `web_search_20250305` and the fetch entry has type `web_fetch_20250910`. Each has its own `max_uses`, here 3 and 5, and citations are enabled on the fetch tool. The Messages API call below runs on `claude-opus-5-6` with `max_tokens` set to 4096.

```python
import anthropic

client = anthropic.Anthropic()

response = client.messages.create(
    model="claude-opus-5-6",
    max_tokens=4096,
    messages=[
        {
            "role": "user",
            "content": "Find recent articles about quantum computing and analyze the most relevant one in detail",
        }
    ],
    tools=[
        {"type": "web_search_20250305", "name": "web_search", "max_uses": 3},
        {
            "type": "web_fetch_20250910",
            "name": "web_fetch",
            "max_uses": 5,
            "citations": {"enabled": True},
        },
    ],
)
print(response)
```